**Brand-new machine, zero work orders, already down. What can Claude go on?**

It has two fallbacks. For a new asset with no maintenance history, the breakdown-diagnosis skill in Anthropic's Claude for Manufacturing plugin tells Claude to turn to the manufacturer's manual and to sibling assets, meaning other machines of the same model. The skill also requires Claude to state which of these it used, so the technician can tell whether a candidate cause rests on the manual or on the records of sibling machines.